Auto-update on combined with QA strictness off is one case of Legal Builder Hub profile settings that pull against each other. A practice profile matching none of the installed plugins is another. When a change would create a conflict like these, Claude is instructed to point it out to the user. The instruction is the "Flag internal inconsistency" guardrail of the `customize` skill in Anthropic's claude-for-legal repository.